"Can I cap the second opinions at three and keep each one short?" The question comes from an engineer whose agent drafts release notes for a mobile game. The agent runs in Claude Managed Agents (CMA) and consults another model on tone.

He remembers `max_uses`, `max_tokens` and `caching` from the Claude API advisor tool (beta), where the advisor is declared as a tool definition. In CMA the advisor is set up differently: it is the `advisor` member of the agent's `multiagent` block, written as `{"type": "enabled", "model": ...}`. That configuration offers none of the three options, so he has no `max_uses`, `max_tokens` or `caching` to set there. He chooses the advisor's `model`, leaves the three options out of the agent configuration, and follows the advice through thread events on the session's event stream.